Expired and replaced refresh tokens in Sign in with Claude (beta) both get `invalid_grant` when an app tries to use them. A token is replaced, for instance, when the user signs in again with offline access (the approval that lets the app keep its access), since that sign-in ends the earlier tokens. This is why an app should store only the user's newest refresh token. The identical error appears after a user unlinks the app, so receiving it doesn't establish that an unlink took place.